**Walk me through a concrete before-and-after of the async swap**

*Abstract explanations lose me. Numbers would help. How is it different from the ordinary loop?*

Say you send messages 1 through 5 to the Claude API as a background compaction request (beta `compact-2026-09-04`). The user keeps chatting, so messages 6, 7 and 8 are added before the summary returns. Once you swap, the history reads: compaction block, 6, 7, 8. The block is the summary standing in for 1 to 5.

The regular compaction loop waits for the response and then overwrites the entire history with the returned message. Doing that here would drop 6 to 8, so the background version replaces only what the request contained.